**`forceLoginOrgUUID` in a profile with network proxy keys**

Added to a Claude Desktop managed profile that holds the network proxy keys, `forceLoginOrgUUID` lets an administrator keep both `relaunchEnforcementHours` and `configRecheckIntervalMinutes` in the Enterprise Admin Console instead of setting them in the profile. With the proxy keys alone, the device would ignore the console's `relaunchEnforcementHours` and use 24 hours. The key has a second effect: sign-in on that device is limited to your organization. A managed profile here means a macOS configuration profile, a Windows registry policy, or Linux's `/etc/claude-desktop/managed-settings.json`.